Three of Kofi's tutoring clients are late on their invoices. One is a few days behind, one is well overdue, and one already told him she would pay next week. Sending all three the same message would feel wrong, and he wants to read each note before it goes.

The remind-about-invoices skill, part of the Invoices & Payments for GoHighLevel plugin that MakeBox lists in the Claude plugin marketplace, writes a payment reminder for each late invoice. Each reminder is matched to how late that invoice is and to what the customer already said. The skill sends the reminders from GoHighLevel by SMS or email, and only after approval. For Kofi, that means a separate reminder per late invoice, shaped by its lateness and the client's earlier reply, which he approves before it is sent.